**Idle sessions that stop without being asked**

An idle Claude Code background session can be stopped without any action from you when the machine remains short of memory. Unpinned idle sessions go first. An idle session that is pinned gets stopped as well, though only when stopping the others released nothing. The component that makes this call is the supervisor, the process that runs the background sessions shown in agent view, a feature in research preview.